An Admin API key manages an organization on Claude Platform. It is one of two kinds of API key, and its counterpart, the Developer API key, does a different job: calling Claude. Before creating a key, check which job you have. A program whose purpose is to send requests to Claude through the Claude API needs the Developer kind, not the Admin kind.